**`actor`, `file_name`, and `content` can hold personal data (Inference hooks)**

`actor`, `file_name`, and `content` are fields of a file frame, the request that Anthropic sends to an AI security server when a member uploads a file covered by a file check. File checks are a beta part of Inference hooks, which only Claude Enterprise organizations have. All three fields can hold personal data, so the server should keep them out of general-purpose logs. An `actor`, for example, can include an email address:

```json
"actor": {
  "type": "user",
  "id": "user_01AbCdEfGhIjKlMnOpQrStUv",
  "email_address": "alice@example.com",
  "groups": [{ "name": "Finance" }]
}
```